An `mcp_oauth` vault credential in Claude Managed Agents (beta) cannot be created or updated with a `refresh` block from a `limited` cloud sandbox. The block is named `Refresh` in the C# and Go SDKs. Such a Claude API call returns 403 for a key from any organization. Validating an `mcp_oauth` credential from the sandbox is rejected too, with 400 for the session's organization and 400 or 403 for another organization. Both errors already apply, without waiting for the staged rollout from December 14, 2026.